A freelance translator has chatted with Claude for months and would like to delegate whole jobs, yet she cannot think which parts of her week qualify. Austin Lau of Anthropic offered a shortcut in his June 2026 article on Claude Cowork, the workspace in the Claude desktop app where a user describes an outcome and returns to finished work: ask Claude itself. His reasoning is that Claude has memory and can search past conversations. A user who is unsure what to hand off can therefore put two questions to it, namely which tasks they do most often and which of those to try in Claude Cowork. The translator might write, "Look through my past conversations. Which tasks do I do most often, and which should I try in Claude Cowork?"